**README excerpt: the model allowlist in our Python routing module**

This module picks a Claude model for each Messages API request. The allowlist holds every model ID that supports thinking, the feature in which Claude reasons through a problem before replying.

```python
THINKING_MODELS = {
    "opus": [
        "claude-opus-5-6", "claude-opus-5-5", "claude-opus-5",
        "claude-opus-4-8", "claude-opus-4-7", "claude-opus-4-6",
        "claude-opus-4-5-20251101",
    ],
    "sonnet": [
        "claude-sonnet-5-6", "claude-sonnet-5-5",
        "claude-sonnet-5", "claude-sonnet-4-6",
    ],
    "haiku": ["claude-haiku-5-5", "claude-haiku-4-5-20251001"],
    "fable": ["claude-fable-5-2", "claude-fable-5-1", "claude-fable-5"],
    "mythos": [
        "claude-mythos-5-2", "claude-mythos-5-1",
        "claude-mythos-5", "claude-mythos-preview",
    ],
}
```

**Reading the list.** It covers seven Opus models, four Sonnet models, two Haiku models, three Fable models and four Mythos models. Copy the IDs exactly. Two of them end in a date: `claude-opus-4-5-20251101` and `claude-haiku-4-5-20251001`. The only 4-series Sonnet entry is `claude-sonnet-4-6`.

**What membership does not tell you.** A place on the list means that the model can think. It says nothing about whether thinking can be switched off. In the Messages API, thinking is on by default, and `thinking: {"type": "disabled"}` turns it off only on models that accept that value. The router therefore must not attach that setting to every request. Confirm acceptance for the specific model before adding a route that disables thinking.

The opposite case also exists. Where thinking is off by default, the request has to set `thinking` to turn it on, so a route that depends on reasoning should not rely on the allowlist alone.

**Adding a model.** Verify thinking support for the new ID, then note its default and whether it accepts `disabled`.